**Program status updated** is the Claude Console label for the organization webhook event that signals a customer's Enterprise Frontier Safeguards (EFS) status might have changed. A platform subscribes an endpoint to it in the Console, or names the event through the API:

```json
"enabled_events": ["user_profile.program_status_updated"]
```

Java and PHP call the list `enabledEvents`, while C# and Go call it `EnabledEvents`. Organization webhooks exist only on Claude Platform. An organization approved to offer EFS usually doesn't have to request access to them.